An amateur astronomy app has a Claude API agent that plans observing nights. One step pulls hourly cloud forecasts for twenty viewing sites, and those tables stay in the conversation long after the agent has learned which site is clearest.

The forecast lookup suits a subagent: a nested agent loop that handles one self-contained, bulky step. The subagent calls the forecast tool, keeps the heavy results inside its own loop, and hands the parent a single line such as "Ridge Park, clear from 10 pm." It can optionally run on a cheaper model than the parent.

Delegation is the wrong move when the deciding model needs the intermediate material to judge well. If the planner must weigh patchy cloud at one site against wind at another, it should see the tables itself. A subagent also starts a fresh prompt prefix and shares no cache with its parent.